Metadata is immediate and the body is awaited: that split governs async raw responses in the `anthropic` Python SDK 1.x. Once `raw = await client.messages.with_raw_response.create(...)` has finished, the body comes from `await raw.text()` or `message = await raw.parse()`. A header lookup such as `raw.headers["request-id"]` takes no `await`. Six more attributes belong to the never-awaited group with `.headers`, namely `.elapsed`, `.http_response`, `.request_id`, `.retries_taken`, `.status_code` and `.url`.